RICE scoring, which calculates (Reach x Impact x Confidence) / Effort for each initiative, has a stated range of use in the roadmap-update skill of Anthropic's Product Management plugin. The skill recommends it when a quantitative, defensible prioritization is needed and calls it good for comparing a large backlog of initiatives. It also notes a limit: RICE is less good for strategic bets where impact is hard to estimate.